Payroll-prep, a skill in Anthropic's small-business plugin, lets Claude stage a payroll run but never submit it. Staging means preparing the approved hours and pay so the run is ready; submitting is left to the business owner. The skill never calls `run_payroll`, the Gusto tool that would execute the run. The rule applies to QuickBooks Payroll exactly as it does to Gusto, and the skill puts the principle this way: "a connected payroll system is not permission to run payroll."